An engineering lead at a travel booking company is evaluating a Claude plugin that answers business questions from shared metric definitions. He likes to know what a product runs on, so he asks what sits underneath and whether that part is open source.

For the Motley AI plugin, the answer is SLayer. Motley is built on SLayer, which is Motley's own open-source semantic engine.

The distinction between the two names helps his notes. Motley is the product that gives Claude a governed semantic layer over a connected business database, covering shared metric definitions, dimensions and table relationships, and it requires a Motley account. SLayer is the engine that Motley is built on, and it is the part described as open source in the Motley AI listing.